**We still send the `fine-grained-tool-streaming-2025-05-14` beta header to the Claude API, but one tool should keep getting buffered, validated parameters. Can a single tool opt out?**

It can. Put an explicit `false` in that tool's `eager_input_streaming` field. The tool then keeps buffered streaming, where the API buffers and validates each parameter value before sending it, even though the request carries the header. In a Python tool definition, add this entry next to `name`, `description` and `input_schema`:

```python
"eager_input_streaming": False,
```

Omitting the field would not work here. The header switches on fine-grained streaming (unbuffered, unvalidated input) for tools whose field is unset, so only the explicit `false` preserves buffering while the header is present.